"Which of these two needs a caching exception?" That comment appeared in a code review for a database-migration agent in which Claude runs terminal commands and rewrites SQL files. The author had added a branch that stripped cache markers whenever either ability was in the request.

The reviewer's answer was neither. The bash tool (for commands) and the text editor tool (for file edits) are both standard client tools on the Claude API, and neither has a special interaction with prompt caching, the feature that reuses an unchanged prompt prefix across requests. The branch guards against nothing.

Remove it and follow the ordinary pattern: set `"cache_control": {"type": "ephemeral"}` on whichever tool is last in `tools`. Should misses persist, check the general causes instead. Edited tool definitions invalidate the entire cache, and a changed `tool_choice` or `disable_parallel_tool_use` invalidates the messages cache.